Analyzing what developers type into Claude Code requires the prompt text to be present in the OpenTelemetry logs. Kashyap Coimbatore Murali's Claude Code ROI guide (in Anthropic's claude-code-monitoring-guide repository) shows an example query on `claude_code.user_prompt` events that selects `user.account_uuid`, `prompt`, `prompt_length` and `event.timestamp`, limited to the last 30 days with `event.timestamp >= now() - 30d`. A note on that query says the actual prompt content is captured only after setting `OTEL_LOG_USER_PROMPTS=1`.